**Worked example: from a statement to a projection with BlackRock Advisor Center**

This example follows an advisor through four requests and matches each one to a skill in the BlackRock Advisor Center plugin from the Claude marketplace.

**Request 1: "Create a portfolio from this statement."** Creating a portfolio from a statement is a listed use of `guided-portfolio-builder`, as is building one from tickers or weights. The skill can build, import, modify or clone portfolios, but it acts only after the advisor has confirmed both the holdings and the write action. The portfolio is therefore created once that confirmation is given.

**Request 2: "What benchmark fits?"** This question belongs to `guided-benchmark-selection`, which helps choose or confirm a benchmark subject, meaning the thing that the portfolio is compared against. The same skill would apply if the advisor had asked to set a benchmark or to compare the portfolio to a model or index.

**Request 3: "Review the saved portfolio."** The `portfolio-review` skill applies Advisor Center analytics to a saved portfolio, household or model. Its output is four sections rendered inline in the chat, with material that includes a portfolio snapshot, stress scenarios, opportunities and fund health.

**Request 4: "Project wealth."** Requests to project wealth or to show modeled performance call for `wealth-projections`. Besides projected wealth and modeled performance, the skill explains the methodology and the treatment of advisory fees, and it also covers performance or projection requests that are unsupported.